# Questions and Answers on Adjusting Requests in the Anthropic Go SDK

These questions come up when Go code modifies Claude API request structs before sending them. The names `p`, `animal` and `FooParams` are illustrative.

**Will the SDK catch a required field that I forgot?**
No. The Anthropic Go SDK makes no check that required body or query fields are set. Leave out `MaxTokens` and it travels as `0`, a value the API can accept while returning no output.

**The API specifies an integer for `x`. Can I send a float?**
Yes. Request structs have a `.SetExtraFields(map[string]any)` method for putting non-conforming fields in the body:

```go
p.SetExtraFields(map[string]any{
	"x": 0.01,
})
```

**What happens if the struct already has a value for that key?**
The extra field overwrites it.

**May I pass untrusted input to `SetExtraFields`?**
No. For security reasons, the method should receive trusted data only.

**How do I replace an entire struct rather than one key?**
The generic `param.Override` function sends a custom value where a struct would normally go. This line puts the number 12 in place of an object:

```go
custom := param.Override[anthropic.FooParams](12)
```

**How do I edit something nested inside a union?**
A request union is a struct with an `Of`-prefixed field for each alternative. It exposes methods for its subproperties, and these return a pointer if the value exists. Confirm that the pointer isn't `nil`, then assign through it:

```go
if address := animal.GetOwner().GetAddress(); address != nil {
	address.ZipCode = 94304
}
```